**Q: Can I get the DNS part of Sign in with Claude publishing out of the way before I'm ready to submit?**

Yes, and it's worth doing. The checklist on your OAuth app's page in the Claude Console has a **Prove your domain** step, where you can set the homepage and get the DNS record ahead of time. Publishing can ask for that record, a TXT record, as proof that you control the app's domain, which is the domain of its homepage. DNS changes can need as long as 48 hours to take effect, so a record added on launch day could hold you up. Begin well before the app has to be live. Sign in with Claude is a beta service.